A small team building a recipe organizer maintains its own buffer code for stitching together tool arguments from streamed Claude responses. A new hire wonders whether the code is needed at all.

Often it is not. Where a Claude SDK provides an accumulator helper, the helper assembles the streamed tool input. In the Anthropic Python SDK, a stream opened with `client.messages.stream(...)` yields the finished input like this:

```python
final_message = stream.get_final_message()
for block in final_message.content:
    if block.type == "tool_use":
        print(block.input)
```

Manual accumulation, meaning joining the `partial_json` string from each `input_json_delta` event and parsing when the block closes, fits two cases. One is an SDK that offers no helper. The other is a wish for full control over how the input gets assembled. If neither describes the recipe team, the helper can replace their buffer.